A sales director at a logistics software firm already has Claude open most of the day. Whenever she needs to know something about a potential buyer, she leaves the conversation, looks it up elsewhere and comes back. She wonders whether that information could live inside Claude.

Common Room is listed in the Claude marketplace as a connector plugin, under the tagline "Your GTM Copilot" (GTM stands for go-to-market). According to its listing, the connector lets users "Embed complete buyer intelligence directly within Claude, and act on it." That claim has two halves that match her problem: the information about buyers is available in Claude itself, and she can take action on it from there. The listing is at claude.com/marketplace/plugins/common-room-connector, and it carries an "Add to Claude" button.